An administrator scripts laptop setup for new staff. His script runs `claude plugin install` for the team's Claude Code plugin, and he expected a question about the API address. None came, and the output included a `userConfig options not yet set` line.

The `claude plugin install` shell command never prompts for `userConfig` values, the options a plugin's manifest asks users to supply. It prints that line when some remain unset. He has two ways to set them from the shell.

At install time, he passes each value as `--config KEY=VALUE`:

```bash
claude plugin install my-plugin@my-marketplace --config api_url=https://api.example.com
```

After installation, he can instead pipe a JSON object of values to `claude plugin configure --values-stdin`. Either route fills in the options without the in-session dialog.